**Q: I set up a `type: "agent"` hook on `PermissionRequest` in Claude Code so that a verifier could approve permissions for me. The permission flow looks exactly as it did before. What's wrong?**

`PermissionRequest` doesn't support agent hooks, the type that spawns an agentic verifier with tool access. When you configure one on this event, Claude Code skips it and the permission flow proceeds unchanged, which matches what you see.

The event supports four hook types: `command`, `http`, `mcp_tool` and `prompt`. To allow or deny a request from a hook, return the decision object from a command, HTTP or MCP tool hook. The similarly named `PermissionDenied` event does support all five types, including `agent`.